Every attempt to link an account to a new language-tutoring app fails with `access_denied`, whoever tries. Customers fail, and so do the developer's own colleagues. With a failure rate that complete, the developer suspects the app rather than the people.

One setting in Claude Platform OAuth linked billing (a beta feature on the Claude API) causes exactly this. If the app's **Who can link** setting reads "only" after the name of the developer's organization, nobody can link the app. The redirect URI receives `error=access_denied`, and the `error_description` of `the user declined the request` gives no hint about the setting.

To fix it, the developer opens the app's **Settings** tab, selects **Any Claude user**, and clicks **Save changes**. Anyone whose attempt failed can then be sent to approve again with a new pushed authorization request.